Each work order at a city bus depot passes through a maintenance agent built on the Claude API. It reads the vehicle record, then the fault codes, then parts stock, returning to the model after every lookup. The responses are short, yet mechanics wait a long time.

The count of calls is the likely cause. Every model call pays its own time to first token (TTFT), the delay before output starts, so in a multi-turn agent the number of calls is often the dominant term. Agent-loop efficiency attacks it in two ways. To make fewer calls, run the predictable lookups before the first model call and put the results in the first user turn. To overlap work, run independent parallel tool calls concurrently and return every result in a single user message, before any text. Tools with side effects or ordering needs may stay sequential, and each change needs checking on the eval.